**We run our Claude Code project threads in a self-hosted environment. Starting fresh threads hasn't made the repo's skills or commands show up. What are we missing?**

A new thread isn't the fix for this case. In Claude Code Projects (public beta), a cloud thread running in a self-hosted environment doesn't load the skills, agents, or commands stored under `.claude/` in its repositories. Add your skills, agents, and commands to the runner image instead.

The advice to ask Claude for a new thread belongs to other situations: threads started before October 1, 2026, and threads started before December 8, 2026 with a repository name that begins with a dot, other than `.github` or `.permissions`.